**Plan summary: what Claude Cowork costs across Anthropic's plans**

Claude Cowork, which carries out multi-step tasks in a user's chosen files and tools, is included in the Pro, Max, Ultra, Team and Enterprise plans.

| Plan | Listed price | Anthropic's description |
|---|---|---|
| Pro | $17 per month with the annual subscription discount ($200 billed up front), or $20 billed monthly | Quick tasks like organizing a folder or pulling together a short report |
| Max | $100 per month | Everyday use on longer, more complex tasks |
| Ultra | $200 per month | Even more Cowork, for power users who hand off work throughout the day |
| Team | $20 per seat per month | Teams of 2 to 150 |

The figure $200 appears twice with different meanings. On Pro it is the up-front charge for the annual subscription, and on Ultra it is the monthly price. Pro also carries a caution from Anthropic: limits run down faster in Cowork than in Chat, so heavy usage is a reason to consider upgrading.

On Team, Cowork and the Slack plugin come with both seat types, standard and premium. Self-serve seat management and extra usage at API rates are included too.

Enterprise customers also have Cowork in their plan. Available to them are OpenTelemetry observability, the Analytics API, usage analytics and admin controls.

Usage limits apply, applicable tax is left out of the prices shown, and both prices and plans are subject to change at Anthropic's discretion.